A recruiting assistant combines web browsing with a custom tool that saves candidate notes. Its developer drafted one wrapper that attaches the current tab report to every tool result, including note saves and failed clicks.

The wrapper needs conditions. With the browser use tool (`browser_toolset_20260801`), tabs are reported in a `browser_state` content block, and three rules govern where it goes:

- Send it only on results that answer a call to a browser member tool, such as `navigate` or `left_click`. The note-saving tool's results don't qualify.
- Include it at most once in each `tool_result`.
- Never include it on a result with `is_error: true`, so a failed click carries no tab report.

To express "no tab state to report," leave the block out. The tab members `new_tab`, `switch_tab`, `close_tab`, and `list_tabs` are the case where a successful result always consists of exactly one such block.